In Slack channels, Claude can act on a member's request using that member's own claude.ai connectors, and an admin may want the results reviewed. On the Enterprise plan, Claude Tag (Claude working in a team's Slack channels) lets an admin require that review. The control for what Claude holds for review is at `claude.ai/admin-settings/claude-tag`, under **Claude's access**, on the tab named **Personal connectors**.